**I assumed the photo upload in Bulk Photo & Video Upload for Etsy only works from a local folder and only for big batches. Right?**

Neither limit applies. The plugin's `bulk-upload-photos` skill takes product photos from a folder or from links, and it uploads them to one Etsy listing or to many. Before uploading, it matches each file to its listing.

As described on the plugin's Claude marketplace page, the skill is meant for a seller who wants to add, bulk upload or import photos to Etsy listings. Sending linked photos to a single listing falls within that description, as does uploading a folder that covers many products.